**Q: How do I revoke someone's access to a Claude plugin I shared?**

In Customize > Plugins, click the "..." button beside the plugin and select "Share." Then click the "x" next to the person or group you want to remove. The plugin disappears from their list right away, and you can do this at any time.

Access also ends in two other cases. Deleting the plugin removes it for everyone you shared it with. And when a member leaves your organization, anything shared with them is removed automatically, so you don't have to clean that up by hand. Plugin sharing is available with specific people on Team and Enterprise plans and with groups on Enterprise plans.